A freelancer building a chat widget for a plant nursery marks each customer message as delivered the moment the send button is pressed. He would rather base that tick mark on what the server reports.

The Send Events endpoint of Managed Agents (beta) on the Claude API, `POST /v1/sessions/{session_id}/events`, returns a `BetaManagedAgentsSendSessionEvents` object. Its `data` array lists the events that were successfully sent to the session. A 200 response for one user message looks like this:

```json
{
  "data": [
    {
      "id": "sevt_011CZkZGPp1iBcp4kaQSihUm",
      "content": [
        {
          "text": "Where is my order #1234?",
          "type": "text"
        }
      ],
      "type": "user.message",
      "processed_at": "2026-03-15T10:00:00Z"
    }
  ]
}
```

The widget can show the tick once the message appears in `data`. Because `data` is an optional field, his code checks that it is present before reading it. The entries are the sent events themselves, such as user messages, interrupts and tool confirmations.